# Quiet logs can hide a recurring edit

Imagine an app that modifies earlier content before each call to `claude-opus-5-5`, yet never sees a 400 error because the Claude API is told to discard invalid thinking. Every turn forfeits the thinking of previous turns, and the extra spending repeats turn after turn. Discarding is meant for narrower purposes: a deliberate drop, such as one following the developer's own summary, or sustaining conversations already under way during a fix. The preserved-thinking setting involved is `"drop_block"`, a value of `thinking.block_binding.prefix_mismatch_behavior` that requires the `thinking-binding-controls-2026-08-01` beta header.